Dana, a compliance analyst, needs a process narrative for accounts payable by Friday. She looked for the Finance plugin in Claude Cowork, but her company's admin manages plugins and it isn't available yet. She assumes she has to wait.

She can skip the plugin. It offers `/sox-testing` and other close and compliance skills as a starting point, but drafting Sarbanes-Oxley (SOX) controls documentation in Claude Cowork works without it. Dana gives Claude access to her folder of walkthrough notes and templates in the Claude desktop app and sends the prompt, in which the risk and control matrix is the table of risks and their controls:

```
Here's how this process runs. Write the process narrative in our standard format, build the risk and control matrix mapping each risk to its control, owner, and frequency, and draw the flowchart. Flag any step where a control looks missing or a segregation of duties issue shows up.
```